**Q: What is Macrobond Assist, and what does it give Claude access to?**

Macrobond Assist is a listing in the Claude plugin marketplace, at claude.com/marketplace/plugins/macrobond-ai-datafeed-mcp, and it can be added to Claude from that page. According to the listing, it connects Claude to 290M+ licensed macroeconomic time series, meaning sequences of economic data points recorded over time. The listing says this connection enables "trusted data discovery, retrieval and analysis directly from AI workflows." Those three activities cover finding the data, pulling it in and working with it. The 290M+ figure and the description of its uses are the listing's own claims about the product.